**Q: What's the gotchas file in the outreach-composer skill for?**

It catalogs the mistakes Claude should avoid when writing outreach email for a business owner. The outreach-composer skill belongs to Anthropic's Small Business plugin, in the GitHub repository anthropics/knowledge-work-plugins, and the file is at `small-business/skills/outreach-composer/reference/gotchas.md`. It describes its contents as "The failure modes that get an owner to stop using this skill after one bad draft."

Each gotcha follows the same pattern: a "Why it matters" explanation, a bad approach and a good approach. Topics include drafting before learning the owner's voice, compliment openers, empty follow-ups, merge-field templates, sending without explicit approval, and sending at volume to inferred email addresses.